A construction-site logging agent in TypeScript on `claude-opus-4-6` has the API condense its history at a size limit. Right after the first condensation, a 404 appears and a large upload follows.

The agent combines message threads (beta, header `message-threads-2026-08-12`) with compaction at a token threshold, the `compact_20260112` edit, which threads accept in one form on the Claude API, Claude Platform on AWS, and Claude in Microsoft Foundry. After `stop_reason: "compaction"`, the SDK thread helper's next turn gets a 404 error. The helper then replays the full conversation, compaction block included, in a new create request, or it stops using `thread`.

Since messages precede the block in a replay, the API might not store it. In that case the helper replays every turn or stops using `thread`. Starting a new thread from `thread.params` with only the block, if its `content` isn't `null`, sends just the summary.